**Q: I'm a brand manager, not a lawyer. Will the ip-legal infringement triage still give me results?**

Yes, with a warning and a brief attached. The infringement-triage skill in Anthropic's claude-for-legal repository has a non-lawyer gate: before issuing output, Claude is told to read `## Who's using this`. If the role is Non-lawyer, the output warns that it is a research triage, not legal advice. It names risks including Rule 11 sanctions for a baseless assertion, declaratory-judgment exposure for a threatening letter, treble damages on the patent side and fee awards in unfair-competition cases. The triage is delivered alongside a 1-page brief for an attorney covering the right at issue, the posture, facts and evidence, factors surfaced, defenses flagged and three questions to ask.